**Giving every analyst the same search tool**

Priya runs IT for a research firm that uses Claude Desktop on 3P. She keeps emailing setup steps so that analysts can connect Claude to the firm's document search. Half of them skip the email, and a few delete the connection by accident.

A managed MCP server solves both problems. In Claude Desktop on 3P, this is a connector that an administrator deploys to users' devices. It can be remote, reached over HTTP or SSE, or local, running over stdio. Once Priya deploys it, the connector shows up in each analyst's connector list automatically, so nobody has to follow setup steps to add it. Users also can't remove a managed MCP server, which ends the accidental deletions.